A Console Admin with a Claude API problem starts the support request inside the Console. The first responder is Fin, an AI support bot, which hands the issue to Anthropic's Product Support team if their investigation or input is required. Chatting with Fin takes three actions in the support messenger: "Send us a message," "Accept," and picking the issue, with extra details added if prompted. That messenger, which also searches help resources, shows up in the Console's lower right corner once the logged-in user clicks their initials or name at lower left and chooses "Get help."